# Decision Guide: Where Does This Content Go in a Skill?

An author of a skill for Claude has to place each piece of content somewhere in the skill folder. These rules come from Anthropic's "The Complete Guide to Building Skills for Claude".

**Is it the skill's name, or a statement of what it does and when to use it?** It belongs in the YAML frontmatter, the block that opens SKILL.md. The frontmatter in the recommended template has two fields, `name` and `description`.

**Is it part of the actual instructions?** Write it in Markdown after the frontmatter. The template, which is meant to be adapted with its bracketed parts replaced, begins this body with a top-level heading carrying the skill name and then offers three sections:

| Content | Template section |
|---|---|
| The major steps of the workflow | `## Instructions` |
| A common scenario | `## Examples` |
| A common error message | `## Troubleshooting` |

**Is it detailed documentation?** Move it to the `references/` folder and link to it. The guide calls this practice progressive disclosure, and its advice is to keep SKILL.md focused on core instructions.

**Did you move something to `references/`?** Reference it clearly in the instructions, as the guide's sample does:

```markdown
Before writing queries, consult `references/api-patterns.md` for:
- Rate limiting guidance
- Pagination patterns
- Error codes and handling
```

The pointer answers three questions. It identifies the file (`references/api-patterns.md`), sets the time to read it (before writing queries) and lists the topics inside. Only these few lines appear in SKILL.md, while the material on rate limits, pagination and error codes stays in the reference file.